**Scopes for managing a Zoom Team Chat channel**

Creating a Zoom Team Chat channel uses a scope named for `user_channel`, whereas getting, updating and deleting it use scopes named for `channel`. These OAuth strings, each also available with `:admin`, are:

```
Create           team_chat:write:user_channel
Get              team_chat:read:channel
Update           team_chat:update:channel
Delete           team_chat:delete:channel
List for a user  team_chat:read:list_user_channels
```

They come from the Chat Channels table, as distinct from the account-level one, in the Zoom plugin's `granular-scopes.md` in anthropics/knowledge-work-plugins.